`item.transform` is an array on each text item that pdfjs-dist (PDF.js) returns from `page.getTextContent()`. The pdf skill's REFERENCE.md in Anthropic's anthropics/skills repository reads an item's position from two of its entries: `item.transform[4]` is x and `item.transform[5]` is y. Size is read separately, from `item.width` and `item.height`, and the text itself from `item.str`.

```javascript
const textContent = await page.getTextContent();

const textWithCoords = textContent.items.map(item => ({
    text: item.str,
    x: item.transform[4],
    y: item.transform[5],
    width: item.width,
    height: item.height
}));
```